**When `find-message` fails after upgrading Managed Agents**

An operator who upgrades self-hosted Claude Managed Agents from 0.18.0 to 0.20.0 and then runs `find-message` with the old admin CLI will see the command fail. It's one of the listed operations that work in 0.18.0 and stop working in 0.20.0. The remedy is in the archive you extracted for the upgrade: replace the old CLI with `cma-server-admin` from that new release archive.